**Q: How do I switch off the byte-level stall check in Claude Code? Is it even on for me?**

Set the environment variable `CLAUDE_ENABLE_BYTE_WATCHDOG` to `0` to force-disable the byte-level streaming idle watchdog, a timer that closes a streaming connection once it stalls. The value `1` force-enables it. Note the side effect of `0`: it also turns off the first-byte deadline, the limit on waiting for the first response byte, on connections where that deadline runs.

If you leave the variable unset, the watchdog is already enabled for direct Anthropic API connections and Claude Platform on AWS connections. It is also on for streaming responses over gateway connections that you reach through `ANTHROPIC_BASE_URL` or `ANTHROPIC_AWS_BASE_URL`.

```bash
export CLAUDE_ENABLE_BYTE_WATCHDOG=0
claude
```